**`x-should-retry: false` on gateway spend cap responses**

`x-should-retry: false` is the marker a Claude apps gateway puts on each `429` response it sends when it blocks a Claude Code request because of a spend cap, the limit set by the gateway operator. Because of that marker, Claude Code running in the terminal does not retry the request. It displays the `spend limit reached` message instead.